**`auth` versus `oauth` in Slack plugin configurations**

The name of the authentication block tells the two Slack plugin configurations apart. An `oauth` block containing `clientId` and `callbackPort` belongs to the Claude Code version. An `auth` block containing `CLIENT_ID`, set to `3660753192626.8903469228982`, marks the other one, shown here with its `slack` entry and server URL:

```json
{
  "mcpServers": {
    "slack": {
      "url": "https://mcp.slack.com/mcp",
      "auth": {
        "CLIENT_ID": "3660753192626.8903469228982"
      }
    }
  }
}
```

This second form is what Cursor uses to reach the Slack MCP server.